**Telling project kinds apart without reading the prefix**

Some projects listed by Anthropic's Compliance API have identifiers starting with `claude_proj_` and others with `chan_`, yet the prefix is the wrong place to look for a project's kind. That information lives in `is_coordinated`, the flag separating remote-session projects from chat projects. Matching and comparing should use the entire identifier string, because the `id` field of `GET /v1/compliance/apps/projects` is opaque.